**Q: The Hunter plugin for Claude is only an email finder, right? I'd still handle outreach and CRM updates somewhere else?**

No, its Claude marketplace listing describes more than that. Besides finding and verifying professional email addresses, the listing says that Hunter can "organize leads and lists, run outreach sequences, and push to your CRM -- directly in Claude." That covers three further jobs. The first is keeping leads, meaning prospective contacts, arranged along with lists. The second is running outreach sequences, which are series of messages to those contacts. The third is pushing to your CRM, the customer relationship management system where contact records are kept. By the listing's account, these steps take place in Claude alongside Hunter's contact search.